# Worked example: recovering from a `503` after adding many plugins

An administrator uses the Claude Tag API (beta, Claude Enterprise organizations only, header `anthropic-beta: experimental-claude-tag-2026-10-21`) to extend a Claude Tag Bundle, the resource that carries repositories, plugins, credentials and domain entries. The Bundle has 4 plugins. She sends one request that adds 30 more and receives a `503`.

**Step 1: interpret the status.** On the plugins list, a `503` says that Anthropic couldn't read the list or couldn't complete a check. The change may nevertheless have been stored. A `503` on the repositories list differs: GitHub may be the party that failed or refused Claude's requests, and the stored result can be part of the change as well as all of it.

**Step 2: read before resending.** She fetches the plugin list. Had it shown all 34 plugins, the work would be finished. It shows the original 4, so the change is still needed.

**Step 3: split the change.** Because the failed request added many plugins, she divides it into several. Every plugins request replaces the entire list, so each one carries the current list plus a few additions. She picks five per request for this example:

| Request | List sent | Total |
| --- | --- | --- |
| 1 | Original 4 plus 5 new | 9 |
| 2 | Those 9 plus 5 new | 14 |
| 3 | Those 14 plus 5 new | 19 |

She continues in this way up to 34. Sending only the five new plugins would replace the list with those five.

**Step 4: bound the retries.** If one of the smaller requests also returns `503`, she reads the list again and retries with exponential backoff, for a limited number of attempts, since some causes of this error persist.